**A pairing conversation: taking the web away from an agent**

Two developers are configuring an agent in Claude Managed Agents (beta) to refactor code that already sits in its sandbox.

**Ines:** The `tools` list has a single entry, `{"type": "agent_toolset_20260401"}`. What does the agent get from that?

**Marek:** The entry is the built-in toolset, and including it switches on all eight of its tools: `bash`, `read`, `write`, `edit`, `glob`, `grep`, `web_fetch` and `web_search`.

**Ines:** The refactoring needs nothing from the internet. Can we drop the last two and keep the other six?

**Marek:** Give each of them an entry in the `configs` array with `enabled` set to `false`:

```json
{
  "type": "agent_toolset_20260401",
  "configs": [
    { "name": "web_fetch", "enabled": false },
    { "name": "web_search", "enabled": false }
  ]
}
```

**Ines:** I have also seen a `default_config` object. If it says one thing and a `configs` entry says another, which one applies?

**Marek:** The `configs` entry does. `default_config` is the baseline for every tool in the set, and an entry for a particular tool overrides that baseline.

**Ines:** Our research agent is the opposite case. It has to search the web, and it runs on Amazon Bedrock.

**Marek:** On Amazon Bedrock the web fetch and web search tools are not available, so the toolset will not supply them there. For searching, the agent can use AWS's Web Search Tool, reached through Amazon Bedrock AgentCore Gateway.